An input type, a name, a description and a place in the request: each of these parts of a tool has its own spot in the Anthropic Rust SDK, a beta library for the Claude API. The input type goes in angle brackets and the name in parentheses of `Tool::for_type`. The description is the argument to `.description()`. Including the tool in a request is the job of the parameter builder's `.add_tool()` method.

```rust
let tool = Tool::for_type::<GetWeather>("get_weather").description("Get the weather in a city");
let params = MessageCreateParams::builder()
    .model(Model::ClaudeOpus5_6)
    .max_tokens(1024)
    .add_tool(tool)
    .messages([MessageParam::user("What's the weather in Paris?")])
    .build();
```